Compaction on the Claude API is set up with a trigger config, and there are defined ways in which it can be triggered. It comes with conditions: a set of supported models and a set of beta headers apply, so both should be confirmed before use. Compaction can also be used while streaming.